**Getting a head start on the staff org before it's linked**

*Our admin will link our staff's Claude organization to our customer-traffic organization next week for Enterprise Frontier Safeguards. I'd love to save time. Can I log in to the portal with the staff org, accept terms, and ask for zero data retention now?*

Please wait, since each of those steps can block the link. Until the internal organization (your staff org) is linked for Enterprise Frontier Safeguards (EFS, in beta), avoid three things:

- Using it to open the Verification Portal at portal.anthropic.com.
- Using it to accept terms.
- Requesting zero data retention (ZDR) for it.

Even opening the portal with that organization counts, so tell anyone else with access to it.